After an hour of back-and-forth, Marcus finally has a funnel analysis that uses his team's definition of activation and his preferred layout. He dreads repeating those corrections next week.

In Claude Cowork, that work can be saved as a skill. A plugin skill such as `/metrics-review`, from the Product Management plugin, is only a starting point. Marcus can customize it with his own practices and expertise, or save what he has just done as a skill of his own. In the same task, he writes:

```
Make what we've done in this task so far into a skill, or edit the /metrics-review skill with my feedback.
```

It takes a few minutes of conversation, and from then on the skill runs with his standards.